As a `result.error.type`, `program_error` says a Claude Managed Agents (beta) dynamic workflow failed in one of three ways. Its code failed, it broke a workflow rule that isn't a limit, or it allowed a failure on a thread (or in creating a thread) to end the run. The third path lets outside problems in. A model, MCP server or credential failure arrives as `session.error` on the affected thread's stream and won't end the run unaided, yet it can fail a thread that the workflow then lets end the run. The value alone can't separate a code bug from a dependency failure.